A payroll vendor tells a finance systems administrator that it now rejects signed login tokens that stay valid longer than three minutes. Her Claude Tag sessions reach the vendor through a Bundle credential of type `oauth2_jwt_bearer`, where Claude Tag signs a JWT and exchanges it for an access token. The `jwt_lifetime_seconds` field sets how many seconds each JWT is valid, from 1 to 3,600. She sets it to 180 through the Claude API's beta Update Bundle Credential endpoint, `POST /v1/organizations/claude_tag/bundles/{bundle_id}/credentials/{credential_id}`, and includes `private_key` because changing another `auth` field requires it:

```json
{
  "auth": {
    "type": "oauth2_jwt_bearer",
    "private_key": "<PEM RSA private key>",
    "jwt_lifetime_seconds": 180
  }
}
```

Sending null resets the lifetime to 300 seconds, while leaving the field out keeps the current value.